**Q: New to this. My cookbook research agent is up on port 8000. How do I ask it something, and do I need a token?**

POST a JSON body containing a `prompt` field to a session path that you name yourself. For the server hosting the Python Claude Agent SDK research agent in the Claude Cookbook's "Hosting your agent" notebook, a request looks like this, with `demo-1` as the ID you picked:

```bash
curl -N -s -X POST http://localhost:8000/sessions/demo-1/messages \
  -H 'Content-Type: application/json' \
  -d '{"prompt":"What are the three most interesting AI agent trends right now?"}'
```

No token is needed, and that is a warning as much as a convenience. The server has no auth: it validates the format of the session ID and trusts the caller. Authentication is the job of a gateway placed in front of the container.